**Q: I restarted the Zoom plugin in Claude after setting my token. How can I tell whether the client really picked up Zoom's tools?**

Check for four tool names. The `zoom-mcp` skill in the partner-built Zoom plugin (anthropics/knowledge-work-plugins) says to verify discovery of the Zoom MCP server by confirming that your client can see `recordings_list`, `search_meetings`, `get_meeting_assets` and `get_recording_resource`.

If your client exposes raw protocol inspection, look at `tools/list`; the skill names it as the authority on which tools have been discovered. The plugin also documents the current tool catalog in `references/tools.md`. Keep in mind that some clients show names with a namespace, such as `zoom-mcp:recordings_list`, while the skill treats the raw names as authoritative.